Priya runs marketing alone at a regional bike-touring company. For every trip launch she writes a blog post, a landing page, a few emails and some ads, and by the end the ads sound like a different business from the blog. She wants a guided way to get all of it drafted in the company's own tone.

Claude Academy's use case "Create on-brand content" fits. It is a marketing workflow of about 10 minutes, done in Claude Cowork, and it covers exactly those four kinds of writing: blog, landing page, email and ad copy in your voice. Priya would put her campaign brief, brand guidelines and best past pieces in one folder, point Claude at that folder, and request the whole set in a single prompt. Claude writes each asset back to the folder as its own file.